**Updating an organization's API key on the Claude API**

An API key is the credential that a program presents when it calls the Claude API. Once an organization has a key, the Update API Key endpoint changes that existing key. The endpoint is in beta and belongs to the organization API keys group of the Claude API:

```
POST /v1/organizations/api_keys/{api_key_id}
```

A request has to say which key to change and what to change about it. The URL answers the first question. The path parameter `api_key_id` is a string holding the ID of the key, for example `apikey_01BcDeFgHjKmNpQrStUvWxYz`.

The JSON body answers the second question, and it has only two parameters: `name` and `status`. Neither is required, and each accepts null. A caller can therefore send `name` alone, `status` alone, or both together.

A successful call returns a `BetaAPIKey` object, which is the API's description of the key. A sample 200 response carries eleven fields: `id`, `created_at`, `created_by`, `expires_at`, `key_type`, `name`, `partial_key_hint`, `principal`, `scope`, `status` and `type`, the last with the value `"api_key"`. Of these, only `name` and `status` are also body parameters of the request.

Two strings in that response are easy to confuse. The `id` is the identifier of the key, the kind of value that goes into `api_key_id`. The `partial_key_hint` is a shortened form of the key itself, such as `sk-ant-api03-R2D...igAA`, and in the sample response it is the only form in which the key appears.